**Our MCP server and our identity provider run on separate domains. I assumed Claude expects the login endpoints on the same host as the MCP server. Do we have to move one?**

No, they can stay apart. Claude locates the authorization server for a remote MCP server by reading the protected resource metadata, a JSON document defined in RFC 9728. Its `authorization_servers` field gives the issuer URL, and that issuer is allowed to be on a different host from the MCP server.

For this to work, answer unauthenticated requests with a `401` whose `WWW-Authenticate` header points at the document through `resource_metadata`. The authorization server's host must also serve its own discovery metadata at its `/.well-known/` paths and be reachable from Anthropic's published egress range.